Kenji edits a trade magazine and can't predict when an AI model will be useful. One day it handles a hard rewrite well, and the next it disappoints him on something that looked easy. He swings between trusting it too much and avoiding it, because he has no picture of how it works.

Claude Academy, Anthropic's free education site at academy.claude.com, has a course for this gap: "AI capabilities and limitations". It builds an accurate mental model of what large language models can and cannot do. The course covers five topics, which are next-token prediction, knowledge, working memory, steerability, and context limits. Kenji can take it from the AI Fluency group of courses and use that mental model when deciding which editorial jobs to bring to an AI.